**Incident write-up: a hillclimb report that was read too quickly**

*Illustrative scenario.* An engineer iterated on a Claude tool-use prompt through `baseline`, `v1`, `v2` and `v3`, opened the `report.html` generated from a `hillclimb/v2` `state.json`, and proposed shipping `v3`. A second look found four signals.

**No winner had been recorded.** `summary.best_variant` was missing. In that case the final entry of `variants` is taken as the winner, just as the first entry is taken as the baseline. `v3` held that position only because it came last.

**Some attempts were never scored.** `v3` carried a "WARNING 9 not scored" badge. The badge comes from `Variant.errors`, shaped `{ total, by_class: { [cls]: number }, truncated }`, which counts failed attempts in `errors.jsonl` together with rows marked `status:truncated`. Those attempts never enter the means, so the average described only the attempts that were scored.

**The rows came from two models.** `Variant.model` lists the distinct `row.model` values as a string or an array of strings. `v3` had two, and the report showed a "mixed" chip.

**The cells were neutral.** `Variant.paired` stores, per split and per metric, the paired per-case delta against the baseline. The renderer applies heat tint only according to the `significant` flag, and a delta within noise stays neutral. The stored numbers, kept for audit, showed an interval that included zero.

**Follow-up.** The engineer named `v2` as the winner and flagged `v3`, which makes the renderer add a WARNING badge with a tooltip:

```json
{ "id": "v3", "suspicious": { "note": "Mixed models; rerun needed" } }
```